**Just logged in to Claude for Government and the Usage page says "No seat tier assigned." Can't message Claude either. Did I use everything up already?**

You haven't used anything up. That message means you don't have a seat yet. A seat tier is the allowance package an administrator assigns to a user, and without one the **Usage** page has no allowance to display and you can't send messages to Claude.

Since this isn't a full usage limit, waiting for a reset won't change it. Ask your organization owner to assign you a seat, which is what gives you an allowance and lets you message Claude.